**Q: What should I have ready before logging a deadline with `/deadlines --add` in the claude-for-legal legal-clinic plugin? Do I have to invent an ID?**

A: You don't. The `deadlines` skill in Anthropic's legal-clinic plugin generates an `id` slug automatically:

```
[case]-[short-desc]-[YYYY-MM]
```

You supply the case ID and name, the practice area, and a type chosen from filing, hearing, statute-of-limitations, discovery, cure-period, response, notice or other. It also captures a one-line description of what's due, the due date (with time and timezone if applicable), and the owner student who is responsible. The last input, Source, records where the deadline came from. The skill's examples are "court order served 2026-04-20", "statute 8 USC § 1229a" and "cure period in contract §7".